**What can people in our Slack channel change on the Claude Tag Configure page, and can I lock it down?**

Claude Tag, which is Claude working in your Slack channels, gives a channel a Configure page, linked from the footer of Claude's replies outside Grid-shared channels. Channel members who are also in your Claude organization can set How Claude participates, edit the Channel instructions, and add plugins there. The page also lists the channel's routines and shows its connections and allowed domains read-only.

To lock it, set Channel member edits to Block. The whole page then turns read-only for members, including the How Claude participates choice. One exception remains: a channel manager you've assigned can still edit the instructions and the default model, and can change How Claude participates.